Customers holding an existing discount have one thing to do ahead of any setup work: talk to their Anthropic or Google Cloud account representative. Timing matters because a discount can't be applied to usage that has already happened. This applies to Claude Models on Google Cloud (Anthropic managed), where setup begins with a Google Cloud Marketplace subscription and usage is billed, including what you use while setting up.